**If my hook returns "ask" while Claude Code is in auto mode, do I always get a prompt?**

Normally you do. A `PreToolUse` hook's `permissionDecision: "ask"` in auto mode sends the tool call to the permission prompt, and the auto mode classifier doesn't make the decision.

Calls that Claude Code's own checks also flag are handled differently. These include writes to protected paths and commands that ask to run outside the sandbox. For such a call, the classifier can deny it before you see any prompt. When the classifier approves it, the call normally still reaches the prompt.

`SubagentHandback`, the tool that delivers a subagent's report, is another exception: it gets no prompt, and the call runs.